Anthropic's subagent migration kit, described in an October 22, 2026 article by Diane Sarkis, is one guided workflow for assessing multi-agent systems and moving them to a single agent loop. It chains together the Claude API skills `/claude-api build-eval`, `/claude-api prompt-audit`, `/claude-api hillclimb` and `/claude-api cost-optimize`. A demo comes with the kit, so a builder can try it on a mock system before running it on a real agent.